A university's course advisor runs Claude on Amazon Bedrock and passes catalog search hits into each request. Reviewing the project after autumn 2025, its developer asks which platform changes touched this cloud setup, and whether a prototype on the direct Claude API saw a price change too.

Two changes applied. On September 29, 2025, Anthropic introduced global endpoint pricing for Amazon Bedrock and Vertex AI. The Bedrock deployment fell within its scope, while Claude API pricing was unaffected, so the prototype's prices did not move because of it.

On November 21, 2025, search result content blocks became available on Amazon Bedrock with no beta header required. The advisor could pass its catalog hits as search result content blocks without adding a beta header. That second announcement named Amazon Bedrock only, whereas the pricing change named both clouds.